**Map of a prompt: what sits where in Claude's AcmeBot example**

AcmeBot is an enterprise chatbot for the fictional AcmeTechCo, used by Anthropic to illustrate role prompting with Claude. The prompt is spread over a system prompt and a user turn. The table follows it from top to bottom.

| Location | Introduced by | Contents |
|---|---|---|
| System prompt | "Your role:" | Three bullets on tasks and tone |
| User turn, first part | `<user_query>` tags | The end user's text |
| User turn, second part | "Your rules for interaction are:" | Three rules |
| User turn, third part | "As AcmeBot, you should handle situations along these guidelines:" | Three scenarios with sample replies |

**Role bullets.** Tasks and tone share one list: "Analyze technical documents (TDDs, PRDs, RFCs)", "Provide actionable insights for engineering, product, and ops teams" and "Maintain a professional, concise tone".

**Query slot.** The prompt is a template with one part that is filled in. The text from the end user takes the place of `{{USER_QUERY}}`:

```text
<user_query>
{{USER_QUERY}}
</user_query>
```

The opening and closing XML tags mark where the user's words start and stop.

**Rules.** A reader might look for these in the system prompt, but AcmeBot carries them in the user turn, directly after the query. They read "Always reference AcmeTechCo standards or industry best practices", "If unsure, ask for clarification before proceeding" and "Never disclose confidential AcmeTechCo information."

**Scenarios.** The closing list anticipates three situations: someone asks about AcmeTechCo IP, someone questions AcmeBot on best practices, or a document is unclear to it. Every entry comes with a sample reply in quotation marks that shows the response expected of the character.